To read SEC filings, the agents of The Research Desk workshop app run in a cloud container where `edgartools` is already installed and the network reaches only SEC and package hosts. Knowledge of the `edgartools` API comes from a custom Skill, attached to the analyst agents and uploaded through the Skills API when the desk is provisioned on Claude Managed Agents. That Skill's file is `skills/edgartools/SKILL.md`.